A report header reading `200 sessions (412 total)` tells you that Claude Code analyzed 200 sessions out of 412 and left the others out. The header takes this form, analyzed count first and total in parentheses, when some sessions weren't included. A single run handles at most 200 previously unseen sessions and passes over very short ones. These limits belong to `/insights`, the command that reports on your usage patterns.